Verified, pending, not logged and failed are the four outcomes an event can receive when checked against Anthropic's Access Transparency transparency log (beta). An event counts as verified when a log leaf rebuilt from the served data is committed at its index in the signed log. `axt-verify` tallies events under these outcomes and reports them with the origin, the verified checkpoint's tree size and root hash, and the starting tree size of the append-only check. To receive that report as one JSON object per line, add the `--json` flag.